A part-time evening student is tired of explaining, at the start of each practice session, which state she is sitting for and which subjects trip her up.

The `bar-prep-questions` skill in the law-student plugin of Anthropic's claude-for-legal repository reads those details from her practice profile:

```
~/.claude/plugins/config/claude-for-legal/law-student/CLAUDE.md
```

From it Claude takes her bar jurisdiction, exam format (NextGen, traditional UBE or state-specific), weak subjects and prep course. If the exam format isn't specified, Claude runs the skill's exam-type gate and asks before generating anything, since NextGen and the traditional UBE test materially different subjects. If a jurisdiction is specified, Claude applies the skill's jurisdiction handling: it labels questions by the body of rules that governs them and flags explicitly where her state's rule diverges.